**Q: Dots or dashes? I keep typing `claude-opus-4.7` from memory and want the right strings for the 4.x Claude models.**

These IDs use dashes, so the one you want is `claude-opus-4-7`. Claude Opus 4.6 is `claude-opus-4-6`, Claude Opus 4.7 is `claude-opus-4-7`, and Claude Opus 4.8 is `claude-opus-4-8`. In the other families, Claude Sonnet 4.6 is `claude-sonnet-4-6` and Claude Haiku 4.5 is `claude-haiku-4-5`.

An incorrect ID causes an API error, so copy these strings rather than reconstructing them. The Models API, which returns live data about a model, shows the display name behind an ID. In the Python SDK:

```python
m = client.models.retrieve("claude-opus-4-8")
m.id             # "claude-opus-4-8"
m.display_name   # "Claude Opus 4.8"
```